Malik wrote a document-indexing tool for his law-office colleagues, and it saves its index and log file next to its own program. Once IT deployed it with Claude Desktop on 3P, the saves failed. A packaged build of the tool saved its index but had lost it after the app was launched again.

The tool is a local MCP server in a plugin in the organization plugins directory (`org-plugins/`). Such a server runs as the user, while only administrators should be able to modify that directory. The server should keep its caches and logs outside `org-plugins/`, such as in the user's home folder.

The packaged build is a desktop extension. A server in a `.mcpb` or `.dxt` file loses what it saves in its own folder, because Claude Desktop unpacks the file again after each launch. Writing to the home folder solves both problems.